"Make a settings page" was all that Wei, a first-time founder, planned to type. He wasn't sure how much more a prototype request should say.

For a new feature in Claude Design, the prompt should describe the screen, its sections and how they behave:

```text
Design a new settings page for our SaaS app with sections for account, billing, notifications, and integrations. Include a sidebar nav and make each section expandable.
```

Behavior can include interaction, such as a search with filters and a detail panel that slides in from the right when a result is clicked, followed by "Make it clickable."

A whole flow is described step by step, as a journey. For a free-to-paid upgrade, Wei would start from the dashboard with the upgrade prompt, then list the plan comparison page, payment form, confirmation, and the updated dashboard with premium features unlocked.